An entry in `git.private_hostnames` is the extra step a self-hosted Claude Managed Agents server needs for a Git hostname that resolves to a private address. Write the hostname without a port, and keep it listed in `git.allowed_hostnames` too. This approach applies only when the hostname's DNS records are under your control. When another party controls those records, put the host's IP address in `git.allowed_hostnames` and use the same address in your repository URLs.